An app obtains a user's authorization code from Zoom through a callback of the form `{REDIRECT_URI}?code={CODE}&state={STATE}`, which Zoom sends once the user has clicked "Allow". Two steps come earlier: the user clicks "Add App", and the app sends the browser to `https://zoom.us/oauth/authorize` carrying `client_id`, `redirect_uri`, `response_type=code` and a random `state` value. These are the opening steps of User Authorization OAuth as described by the Zoom plugin, a partner-built Claude plugin in anthropics/knowledge-work-plugins.